**What a self-hosted worker needs before it can mount memory stores**

Mounting memory stores in a self-hosted Claude Managed Agents sandbox takes a credential tied to the session. Anthropic issues that credential for one session and can attach it to the work item claimed from the environment's queue. If it is there, the session's worker also uses it to authenticate. Look for it in the work item's `secret` field, which C# and Go capitalize as `Secret`. Managed Agents is in beta and uses the header `managed-agents-2026-04-01`.